Claude Fable 5.1, model ID `claude-fable-5-1`, is a suitable single model for testing kept thinking after Claude API compaction (beta), being the first to check sent-back thinking against the conversation. The test needs a model that runs this prefix check at each stage: the opening conversation, the compaction request and the follow-up. A model unable to read a thinking block drops it with no error, so mixing models can lose thinking without any request failing. In Python, define one constant and pass it as `model=MODEL` to all the `client.beta.messages.create` calls:

```python
MODEL = "claude-fable-5-1"
```